**Q: What was new in the upgraded Anthropic Console?**

Three additions came with the redesign. First, developers gained shareable prompts, which let them collaborate with teammates directly in the Anthropic Console. Second, Anthropic added support for Claude 3.7 Sonnet, which it called its latest model at the time of the announcement. Third, users got the ability to control the extended thinking budget. Extended thinking is the step-by-step thinking that Claude 3.7 Sonnet can produce and make visible to the user, and its budget is set in the Console as a maximum number of thinking tokens.